**What do I have to set before my first message in a Claude Desktop Code tab session, and am I locked into those choices?**

There are four choices. In the row under the prompt box you pick the environment, which is where Claude runs, along with the project folder and the model. You also choose a permission mode, the setting for how much autonomy Claude has. With those set, type the task and press **Enter** to start.

Two of the four can be changed mid-session: the permission mode and the model. Note that a new session may instead show the environment above the prompt box, or show the prompt box in the middle of the window, and those layouts have their own steps.